EFS, the Enterprise Frontier Safeguards beta on Claude Platform on AWS, is free of Anthropic charges, so its costs come from your cloud provider. That provider bills storage, reads, writes and key operations, along with any applicable network transfer. Transfer costs can be affected by Anthropic reading and writing your bucket from its own regions. To avoid them, Anthropic recommends `us-east-2` for the workspace's **AWS region**, though it isn't required and can't be changed later.